**Five things Claude can create through a marketplace plugin**

Cloud endpoints, IP policies, IP policy rules, secrets and vaults each have a dedicated creation tool in one Claude marketplace plugin. In that order, the tools are:

```
gw_create_cloud_endpoint
gw_create_ip_policy
gw_create_ip_policy_rule
gw_create_secret
gw_create_vault
```

These five belong to ngrok, whose listing describes the product as developer infrastructure for routing and securing traffic to apps, APIs and AI models.